# Worked example: matching links against an MCP App's allowlist in Claude

A connector in Claude's Connectors Directory ships an MCP App, an app embedded in Claude that opens outside links with `ui/open-link` requests. Its listing declares these **Allowed link URIs**, the destinations permitted to skip the **Open external link** confirmation modal:

```text
https://example.com
https://docs.example.com
example-app
```

Two matching rules decide each case. An HTTPS origin entry matches `https://` URLs whose hostname is exactly the listed one, compared case-insensitively and without regard to port; subdomains need their own entries. A custom URI scheme entry, written `example-app` or `example-app:`, matches every URL that uses the scheme `example-app:`, which is typically a deep link into the developer's native mobile or desktop app.

Assume each request follows a button click in the app.

| Requested link | Outcome | Reason |
| - | - | - |
| `https://example.com/pricing` | Opens immediately | The hostname equals the first entry. |
| `https://docs.example.com/getting-started?ref=claude` | Opens immediately | The hostname equals the second entry. |
| `example-app://open/project/123` | Opens immediately, except in Claude Desktop | The scheme is listed, but Claude Desktop doesn't open custom-scheme links. |
| `https://blog.example.com` | Shows the modal | This subdomain isn't listed. |
| `http://example.com` | Shows the modal | The URL isn't HTTPS. |
| `https://example.com.attacker.net` | Shows the modal | The hostname is different. |

The last row shows what exact matching means: the URL begins with the same characters as the first entry, yet its full hostname is `example.com.attacker.net`, so no entry applies. To make the blog link open directly, the developer would add `https://blog.example.com` as a separate line.